Priya inherited a recipe-sharing website and wants a broad assessment today and targeted investigations later, without editing a script for each new question.

The Python version of Claude Platform's orchestration mode example handles both. This single-file agent, which delegates substantive work to parallel subagents through the Claude API, reads its task from the first command-line argument, `sys.argv[1]`. When no argument is supplied, a built-in review prompt takes over:

```python
task = (
    sys.argv[1]
    if len(sys.argv) > 1
    else "Explore the current directory, then give a thorough review: what it does, "
    "code-quality issues, and concrete improvements."
)
```

Running `python orchestration_mode.py` in the project folder therefore requests an explanation of the site, its code-quality problems and concrete improvements. A quoted sentence after the filename replaces that default. Commands run unsandboxed, so she should use an environment that she is comfortable exposing.